On a rented remote machine, a developer ran ten self-written held-out cases against a Claude-based SQL query helper, saw the score in the terminal output and quoted it. The session then ended, and the raw results went with it.

The Claude API eval hill-climbing loop (`/claude-api hillclimb`) has two rules for this. First, any number that will be reported must land in the recorded `vN/` layout, the per-round directory that holds results and transcripts, and never only in a run log. Privately authored held-out cases and their raw results are covered by the rule too.

Second, when the session or machine is ephemeral, such as a CI runner or a remote session, each round's `vN/` is also copied to storage that survives it.